Ten leads can come out with ten identical composites of 0 when the CRM holds no logged engagement for them, the composite being each lead's overall score. A sort over equal numbers still returns a list, but its order is arbitrary. Passing such a list off as a set of priorities is judged worse than saying nothing at all. That judgment comes from the HubSpot scoring reference for lead-triage, a skill in Anthropic's Small Business plugin.